Between an ad impression and a won deal lie four intermediate steps: clicks, Google Analytics 4 (GA4) sessions, leads and deals. A Claude user who wants to see that whole sequence, together with the rate from one step to the next, can run this command from the Windsor.ai for CRM & Pipeline plugin:

```
/full-funnel
```